**Q: Our code sends `anthropic-beta: ce-plugins-2026-09-01` when deleting Plugins, and I thought that header was mandatory. Can I drop it?**

You can. For the Delete Plugin endpoint of the Claude Plugins API (`DELETE /v1/organizations/plugins/{plugin_id}`), `anthropic-beta: ce-plugins-2026-09-01` is accepted but optional, so your current code keeps working as it is. If you do remove it, the request has to include the `anthropic-version` header. A request without the beta header looks like this:

```bash
curl https://api.anthropic.com/v1/organizations/plugins/$PLUGIN_ID \
    -X DELETE \
    -H 'anthropic-version: 2026-10-21' \
    -H "Authorization: Bearer $ANTHROPIC_API_KEY"
```

Just avoid sending neither header. The call applies to Claude Enterprise organizations and needs an Admin API key with the `write:plugins` scope.